Loosening a roster agent's own web filter partway through a multiagent Claude Managed Agents session is not something a mid-session change achieves, as those lists are fixed as defined when the session was created. What can change is the coordinator's side. New coordinator lists for `web_search` and `web_fetch` take effect in all threads, starting with each thread's next turn. The mechanism is a tools update applied to the session while it is `idle`.